**I'm fairly new to all this and inherited an older app that's still on a Ruby 2 release. Will the ruby-lsp plugin for Claude Code be okay with that?**

A Ruby 2 release does not meet the stated requirement. The ruby-lsp plugin, a Ruby language server for Claude Code kept in Anthropic's claude-plugins-official repository, requires Ruby 3.0 or later. That is the only item under the Requirements heading of its README. Version 3.0 itself qualifies, as does any later version. Once you have Ruby 3.0 or later, the README's recommended way to install the language server is `gem install ruby-lsp`.